Consider a data extraction service on Claude Sonnet 5.6 that builds a new JSON output schema for every document type. Compiling schemas takes time, and the organization has only a share of it. When that share runs out, requests are rejected, and the service can try again later or consolidate onto fewer distinct schemas. Claude Opus 5.6 has the same limit. The error code is `schema_compilation_rate_limit_exceeded`, with status 429 on the Claude API and 529 on Amazon Bedrock and Vertex AI.